# Pull request description: remove Anthropic's roles from the EFS bucket

**What this covers.** Our Amazon S3 bucket served as customer-owned storage for Enterprise Frontier Safeguards (EFS, in beta). We created it with Terraform, so Terraform is also the tool that removes its IAM roles, which is how Anthropic's access ends.

**Why now.** Removing access is the fourth and final step of leaving through the Admin API. The three steps before it are done, in the required order:

- [x] The bucket was detached from every workspace.
- [x] The bucket was kept while it drained.
- [x] Its External Storage, Anthropic's record of the bucket, was deleted.

**How to run it.**

1. Open the folder that holds the bucket's Terraform file.
2. Copy the removal command from that file's header, and use the region and the values from setup.
3. Expect warnings about `-target`.
4. Read the plan. Every listed resource must be an `aws_iam_role` or an `aws_iam_role_policy`.
5. Type `yes` only after that check.

**Reviewer question: why not a plain `terraform destroy`?** Without `-target`, it fails and destroys nothing. The key, the bucket, the bucket's settings and its bucket policy all carry `prevent_destroy`. We also want only the roles and their policies gone, so that we keep our data.

**What stays behind.** Sealed Safety Data remains in the bucket until we delete it. If the bucket holds Transcripts and Safety Cases, its lifecycle rules go on expiring those files until we change the rules.

**Watch out after merge.** A later apply in this folder creates the roles again.